**My Poptin tools aren't showing up, and I'm not sure I authenticated the right way. Does Email Campaigns - Automations.app have anything for this?**

It has a skill for that job, `connect-poptin-campaigns`. Its purpose is to connect or troubleshoot Poptin for campaign work. The skill chooses the right MCP endpoint, account or REST authentication, and it diagnoses missing tools, which is the symptom you describe. This matters because Email Campaigns - Automations.app, a plugin on the Claude marketplace with 14 skills for Poptin email campaigns, is instruction-only and Poptin has to be connected separately. The plugin's listing also says that it covers connecting to Poptin with OAuth.